Create Session, `POST /anthropic/v1/sessions` in the Claude Platform's beta Bedrock API, behaves in a particular way when the request includes `initial_events` and the session has an `s3_mount` or `s3_object` resource. It tries to start the sandbox and does not wait for it. If the sandbox does not start, the session is still created. Messages that the session accepted in `initial_events` are kept in that case, so the client should not send them again.